**An older Claude Code behind a gateway that caches on the request body**

Amara administers her company's LLM gateway, a service that sits between developers and the model and caches on the request body. Some developers still run a Claude Code build older than v2.1.181, and the start of their system prompt differs on every request.

The cause is the attribution block, the text at the start of the system prompt that carries the client version and a prompt fingerprint. Before v2.1.181, it also included a per-request token on custom base URLs and Microsoft Foundry connections. On those versions, `CLAUDE_CODE_ATTRIBUTION_HEADER` should be `0` in three cases: the gateway caches on the request body, the gateway forwards requests to a third-party provider, or Claude Code connects to Microsoft Foundry directly.

```json
{
  "env": {
    "CLAUDE_CODE_ATTRIBUTION_HEADER": "0"
  }
}
```

Each affected developer adds this to `~/.claude/settings.json`, which omits the block.